"Do we need to ask the farm co-op for a second bucket?" A C# developer at a crop-planning service raises this in review after spotting two storage fields in the workspace setup code, while the co-op supplied only one bucket.

One bucket is correct. When the Admin API on Claude Platform creates a workspace linked to a customer under Enterprise Frontier Safeguards (EFS), the same registered customer bucket goes in both storage fields. The names vary by SDK language:

| API field | Java, PHP | C#, Go |
| --- | --- | --- |
| `safeguards_storage` | `safeguardsStorage` | `SafeguardsStorage` |
| `transcripts_storage` | `transcriptsStorage` | `TranscriptsStorage` |

The C# code therefore sets `SafeguardsStorage` and `TranscriptsStorage` to the co-op's registered bucket, whether that bucket is in Amazon S3 or Google Cloud Storage. The request must use a credential that can attach storage.